# Decision guide: which Go SDK hook answers your HTTP question?

A successful `client.Messages.New()` call in the Anthropic Go SDK hands back a parsed message. When you need to see or change what happens at the HTTP level of a Claude API call, start from what you want to accomplish.

| Goal | Use |
|---|---|
| Read the status code or headers of one response | `option.WithResponseInto()` |
| Get help while debugging | `option.WithDebugLog(nil)` |
| Add request middleware | `option.WithMiddleware` |
| Replace the default `http.Client` | `option.WithHTTPClient` |
| Trace each request with OpenTelemetry | Register a tracer provider |

**One response, inspected in code.** Declare a variable of type `*http.Response` and pass its address. You still receive the typed message, and the raw response is stored next to it.

```go
var response *http.Response
message, err := client.Messages.New(
	context.TODO(),
	anthropic.MessageNewParams{
		MaxTokens: 1024,
		Messages: []anthropic.MessageParam{
			anthropic.NewUserMessage(anthropic.NewTextBlock("Define a goroutine.")),
		},
		Model: anthropic.ModelClaudeOpus5_6,
	},
	option.WithResponseInto(&response),
)
if err != nil {
	panic(err)
}
fmt.Printf("%+v\n", message.Content)
fmt.Printf("Status Code: %d\n", response.StatusCode)
fmt.Printf("Headers: %+#v\n", response.Header)
```

**All requests, viewed as traces.** The last row differs from the others because it depends on something the application does. When the application registers an OpenTelemetry tracer provider, the SDK emits a span (one traced operation) for each request that it sends. If you expected spans and see none, confirm first that the provider is registered.

**Changing the request path.** The two customization options solve different problems. `option.WithMiddleware` adds middleware to requests, while `option.WithHTTPClient` swaps out the `http.Client` itself for one that you supply.